**All I get back is IDs like `sesn_abc123`. Can a Claude Managed Agents session carry a human-readable label too?**

It can. Include `title` in the body of `POST /v1/sessions` (beta header `managed-agents-2026-04-01`):

```json
{
  "agent": { "type": "agent", "id": "agent_abc123", "version": 1 },
  "environment_id": "env_abc123",
  "async_tools": { "type": "enabled" },
  "title": "Code review session"
}
```

`title` labels the session, whereas `name`, such as `"Code Reviewer"`, is a field of the agent and is sent to `POST /v1/agents`. A session can also be created with no label: a body containing just `agent`, `environment_id`, `async_tools` and a spend-capping `budget` leaves `title` out.